The `inputs` array of a dream, the memory-curation job in Claude Managed Agents (research preview on the Claude API), holds two entry types. Type `memory_store` carries a `memory_store_id` naming an existing store, which Claude verifies, deduplicates and reorganizes. Type `sessions` carries `session_ids`, a list of 1 to 100 past sessions whose transcripts Claude mines for patterns and insights. In the Python SDK the argument looks like this:

```python
inputs=[
    {"type": "memory_store", "memory_store_id": store_id},
    {"type": "sessions", "session_ids": [session_a, session_b]},
]
```